**Listing and adding the members of a workspace with the Claude API**

To find out who the members of a workspace are, or to create a new member, a caller of the Claude API's beta organization endpoints needs only one path:

```
/v1/organizations/workspaces/{workspace_id}/members
```

Sending `GET` to it performs the listing, an operation named List Workspace Members. Sending `POST` to the same address performs the creation, which goes by the name Create Workspace Member.